An office manager reports that meeting room bookings through Claude sometimes stall. Tomás, the developer, checks the MCP server (the program that supplies Claude's booking tools) and finds that the failure text reads "No room has the ID 612." It is accurate, so he wonders what else it could need.

It holds only half of what an MCP tool's error message should carry. Every such message should tell Claude two things: what went wrong and what to do next. His server has a second tool, `find_available_rooms`, that lists each available room's name and ID number, so the complete message is:

```plaintext
No room has the ID 612. Call find_available_rooms to look up the room's ID.
```

The first sentence names the problem, and the second gives the next step. Tomás then checks each of his other error messages for both parts.